Sofia is adding a ten-minute shutdown delay to runner pods on Kubernetes and needs a number for how long the cluster should wait before killing a pod. Her habit has been to guess and round up.

For a Claude Code self-hosted runner (public beta on Team and Enterprise plans) with `--defer-shutdown-max-min <n>`, which needs Claude Code v2.1.238 or later, the stop timeout must be at least the sum of three parts: the `n` minutes, the post-release grace and the drain. At default settings the grace is 75 seconds and the drain takes up to 80 seconds, so the total is `n` minutes plus 155 seconds. For `n` = 10, that is 755 seconds:

```yaml
terminationGracePeriodSeconds: 755
```

Docker Compose takes the value in `stop_grace_period`. The runner prints the sum at startup after `Size the stop timeout to at least`, and Sofia uses that figure whenever she changes other shutdown flags.